Marisol runs a small tutoring company, and her contractor has just added video calls to the company's phone app. The download has grown sharply, and she wants a checklist that the contractor can work from.

The Zoom plugin, kept at `partner-built/zoom-plugin` in Anthropic's `knowledge-work-plugins` GitHub repository, includes a guide titled SDK Size Optimization. It covers reducing mobile app binary size when integrating the Zoom Meeting SDK or Video SDK (software development kits that embed Zoom in an app) on iOS and Android. The guide exists because Zoom SDKs add significant size to mobile apps, and it collects Zoom-recommended techniques from Zoom's official developer forum and blog.

Under the skills it needs, the guide lists two: `zoom-meeting-sdk` and `zoom-video-sdk`, each for iOS and Android. The file is `skills/general/use-cases/sdk-size-optimization.md` inside the plugin directory.